**How an `int` field maps to JSON schema in the Go tool runner**

`int` fields on a tool's input struct turn into properties of `"type": "integer"` when the Claude Go SDK reflects on the struct for its tool runner, a beta helper that automates tool calls. Each property takes its name from the field's `json:` tag, so `A` appears as `a`. Any field tagged `required` is listed in the schema's `"required"` array, giving `"required": ["a", "b"]` for this struct:

```go
type CalculateSumInput struct {
	A int `json:"a" jsonschema:"required,description=First number"`
	B int `json:"b" jsonschema:"required,description=Second number"`
}
```